# Decision guide: which VideoQuality to request in the Zoom Video SDK for Web

Every `stream.attachVideo(userId, quality)` call takes a level from the `VideoQuality` enum in `@zoom/videosdk`. The video-rendering guide in the Zoom plugin for Claude describes the levels and offers an example strategy for picking among them.

| Level | Value | Label | Use in the example strategy |
|---|---|---|---|
| `Video_90P` | 0 | Thumbnail | More than 9 participants |
| `Video_180P` | 1 | Low quality | 5 to 9 participants |
| `Video_360P` | 2 | Standard | Up to 4 participants |
| `Video_720P` | 3 | HD | Spotlighted or active speaker |
| `Video_1080P` | 4 | Full HD (requires webrtc mode) | Not used |

**Do you have no particular layout in mind?** Choose `Video_360P`, the level that the guide recommends as the default.

**Is this the spotlighted or active speaker?** The example strategy checks this first and gives that person `Video_720P`, whatever the number of participants.

**Is it an ordinary tile?** Let the head count decide. Small meetings of four or fewer get 360P, medium meetings of up to nine get 180P, and anything larger gets 90P thumbnails.

**Do you want 720P or 1080P?** Both count as HD video, and HD requires WebRTC mode to be enabled when the client is initialized:

```javascript
await client.init('en-US', 'Global', {
  patchJsMedia: true,
  webrtc: true,  // Required for HD video
});
```

**Are you about to request 1080P?** Ask the device first. `stream.isSupportHDVideo()` reports whether HD is supported on it, and the guide places its 1080P call behind that check:

```javascript
if (stream.isSupportHDVideo()) {
  const hdElement = await stream.attachVideo(userId, VideoQuality.Video_1080P);
}
```